Skills in Claude for Microsoft 365 are saved processes. Anthropic's guidance is that when a process is right, the user saves it as a skill. After that, the team can use it the same way in all four apps that the product covers, which are Excel, PowerPoint, Word, and Outlook.